# Pull request review: restore notes for a Kubernetes cluster

A contributor proposes these commands for the part of a self-hosted Claude Managed Agents restore that follows the database swap. `$server` holds the name of the server's Deployment.

```bash
helm upgrade cma kubernetes/chart --namespace cma -f cma-values.yaml --wait
kubectl -n cma-server port-forward --address 127.0.0.1 svc/$server 8400:8400
echo "$ANTHROPIC_API_KEY" | ./cma-server-admin list-keys \
  -base-url http://127.0.0.1:8400 -env env_01595EKxaaTTGwwY3kyXdtbs \
  -key-file - -all
```

**The first command deploys the wrong chart.** `kubernetes/chart` is the sandbox chart, and at this point only the server chart should be deployed. Run this from the old archive's top directory instead:

```bash
helm upgrade cma-server kubernetes/server/chart --namespace cma-server -f cma-server-values.yaml --wait
```

**Two caveats belong next to it.** On a cluster that uses autoscaling, the usual `helm upgrade` leaves stopped servers stopped, and the two steps for autoscaled servers are what start them. Also, if the command fails while the servers are ready, check the dispatcher's environment key. The dispatcher is the component that manages sandboxes, and its key might be newer than the backup.

**The port forward needs its own terminal.** The command is correct, but it has to be left running so that the server stays reachable on local port 8400. Say that the operator opens a second terminal, points the client at the server there, and uses that terminal for the remaining steps.

**One `list-keys` call isn't enough.** The `-env` flag takes an environment ID, and the keys of every environment need checking. Run `ant beta:environments list`, then repeat the call with each ID that it returns, from the old archive's top directory.